**What's the trick for getting output longer than one request's limit?**

*A coworker mentioned a Cookbook recipe where you "feed Claude its own answer" so it keeps going. How does it work, and can I use it on any model?*

That recipe is the Claude Cookbook notebook "Sampling responses from Claude beyond the max tokens limit" (May 8, 2024). When a reply stops at the `max_tokens` limit, the notebook sends the content of that previous message back as a prefill, which is an assistant message placed at the end of the request, and the response continues from it.

It does not work on every model. Assistant-message prefill is accepted only on the legacy Claude Haiku 4.5 (`claude-haiku-4-5`), which is why the notebook uses that model. Claude Opus 5.5, Claude Sonnet 5.5, Claude Fable 5.1 and Claude Haiku 5.5 answer such a request with a 400.